A procurement officer asks Claude Desktop to look up current prices for standing desks. Instead of results, he gets a pause and a reworded, more general version of his question to confirm. He wonders whether something is broken.

This is the default behavior of web search in Claude for Government. The **Require approval for each search** setting is on by default, so users approve each query before it is sent. Claude first transforms the query into a generic, de-identified search request and shows the user the exact text. The officer reads that text and approves it to let the search proceed.

The approval comes just before the one case where traffic leaves the Claude for Government FedRAMP High boundary: the call to the search provider's API.